**Adding a marketplace that claude.ai hosts**

For most plugin marketplaces, Claude Code needs a location such as a GitHub `owner/repo`, a git URL, or a path, because it can't look up a marketplace (a plugin catalog) from its name. Marketplaces hosted on claude.ai are the exception, since the name is what you pass. Run `claude plugin marketplace add --claudeai <name>` at a shell prompt. You can recognize these marketplaces because their names start with `claudeai-`.